**Thinking blocks with adaptive thinking on Claude Platform**

Thinking blocks are what a developer works with to get at Claude's reasoning when using adaptive thinking on Claude Platform. With adaptive thinking in use, an application can read the reasoning, and it can stream the reasoning. The developer can also count the tokens that the reasoning takes. Anthropic's cookbook entry "Work with thinking blocks" covers all of these tasks: using adaptive thinking, reading, streaming and token counting.